The proposal-builder skill's output template, from Anthropic's Small Business plugin, tells Claude to end the owner's review with one send question. It is a single yes-or-change, not a checklist of options. The template also says never to send without an explicit yes, because a priced document commits the owner's money, calendar and reputation. Its made-up example closes with: "Send to Dana for signature via DocuSign, or do you want to change anything first?"